CodeWords, a plugin in the Claude marketplace for building AI agents and automations by chatting, provides four tools beyond its service, workflow, and user secret tools:

- `consult_docs`
- `search_templates`
- `run_code`
- `todo_write`

On the plugin's listing, `consult_docs` and `search_templates` open the list of tools and `todo_write` closes it.